`human_review_on_with_external_storage` and `transcripts_storage_required` share a remedy: add a setting to `inference_data_privacy` in the same Claude Admin API request. Either can answer an attach or a Create Workspace request for a customer-owned Amazon S3 bucket (Enterprise Frontier Safeguards, beta). The first means Anthropic Human Review is on, so set `human_review` to type `disabled`. The second needs `transcripts_storage` set as well. This Python attach request covers the first:

```python
import anthropic

client = anthropic.Anthropic()

workspace = client.beta.organization.workspaces.update(
    "wrkspc_01JwQvzr7rXLA5AGx3HKfFUJ",
    inference_data_privacy={
        "safeguards_storage": {
            "type": "external",
            "external_storage_id": "estrg_01SDCCSbTxrXDpWc1phhtcfK",
        },
        "human_review": {"type": "disabled"},
    },
    betas=["efs-2026-10-01"],
)
```